SEP-1850, PR-Based SEP Workflow, made the file-based approach the primary way to handle SEPs, the proposals of the Model Context Protocol (MCP). Created on 2025-11-20, it explained that keeping two overlapping canonical processes risked divergence and confused contributors. A single primary method lowers cognitive overhead for newcomers, keeps the body of SEPs consistent, and makes maintenance simpler for sponsors, the maintainers who champion proposals. SEP-1850 is Final and serves as a historical record.